Hoping to catalog every standing instruction and tool definition given to Claude across teams, a developer at an events company searches the requests that reach his screening endpoint. He finds none of them.

They are never sent. His endpoint is an AI security server for Inference hooks, offered only to Claude Enterprise organizations. The transcript in `messages` is the conversation up to the current model call: message text, tool calls and their results, extracted attachment text, and prior turns. System prompts, tool definitions, Claude's hidden reasoning, and raw file bytes are always excluded. Only a file frame, sent before a covered file is stored in organizations with **Check files** on, can hold a file's bytes. When Claude gets just an attachment's file path, the transcript holds only the text that tools return from that file. His catalog has to be built from somewhere else.